# Review comments on a draft Claude Code messaging guide

A teammate drafted notes on how Claude Code sessions receive messages from each other. These comments correct five lines.

> Run `/config crossSessionInbound=accept` to let messages in.

Claude Code rejects that shorthand for this key. Either edit a settings file or open `/config` and select a value in **Messages from your other sessions**. That row needs v2.1.232 or later, writes to user settings, and is absent while managed settings or the `--settings` flag sets the key.

> With nothing set, auto mode counts as bypassing and plan mode as prompting.

When no value applies, Claude Code decides per message by classing both sessions as bypassing permission prompts or not, apart from exceptions such as messages refused in some Agent SDK apps. Auto, `acceptEdits` and `dontAsk` count as prompting. Plan mode counts as bypassing in interactive terminal sessions with bypass permissions available.

> Changing modes affects only future messages.

Held messages are affected too. If the session's class changes while messages are held, the inbound rules run again, newly acceptable messages are delivered, and a notice appears.

> A background session loses held messages after five minutes.

Five minutes is the default for `dialogExpiry`, the approval deadline, but the approval dialog stays open past it while no terminal is attached. The message is dropped only when the dialog goes unanswered for a full deadline period after you attach.

> In the Desktop app, click Approve.

The Desktop app can't show the approval dialog. A held message there waits until the `dialogExpiry` deadline, the way it does in non-interactive sessions.